**Q: We onboard a few people every month and I'd love to script the invitations from our Rust tooling. Can the Anthropic Rust SDK create an invite and let me look it up afterwards?**

Yes. Organization invites are handled by `client.beta().organization().invites()`, which is part of the SDK's beta namespace. Calling `create(InviteCreateParams)` sends `POST /v1/organizations/invites` and returns a `BetaOrganizationInvite`. To fetch a single invite later, use `retrieve(InviteRetrieveParams)`, which sends `GET /v1/organizations/invites/{invite_id}` and returns the same `BetaOrganizationInvite` type. When you want to browse invites instead of fetching one by ID, `list(InviteListParams)` sends `GET /v1/organizations/invites` and returns `Page<BetaOrganizationInvite>`.

```rust
// params: InviteCreateParams -> BetaOrganizationInvite
client.beta().organization().invites().create(params).await
```